Kwame, a pharmacology researcher, asked Claude to build an animated figure from a data file. It looks impressive, and he is about to show it at lab meeting without looking any closer.

The visualization lesson in AI Fluency for Scientists, a beta course on Claude Academy, puts a check before that step. It warns that a first version of a figure may have faults, such as a wrong label, missing points or a control that does nothing.

The check is short. Kwame opens the data file and compares three values in the figure with the data they came from. If something is off, he tells Claude what he sees and asks it to fix it. The lesson places this check right after the figure is built and before asking Claude to add more interactivity.